A grant application for a community oral-history archive needs a budget line for model costs. The developer has been copying prices from blog posts into a spreadsheet, and she cannot find trustworthy numbers for bulk jobs or for prompts that are reused across many transcripts.

The complete Claude price list is on the Pricing page at https://platform.claude.com/docs/en/about-claude/pricing. Batch discounts and prompt caching rates are included there, so it covers both gaps in her sheet.

For Claude Haiku 4.5, the base price is $1 per million input tokens and $5 per million output tokens, and Batch API requests are 50% off. If she compares several models, she should look up caching rates for each one. The price of a cache read differs by model, so the $0.10 per million tokens for Claude Haiku 4.5 cannot be copied down the column.